**Q: I got a draft back from Claude Cowork that needs fixing. Should I start a fresh task or keep going in the same one?**

Keep going, and match the fix to how wrong the draft is.

If the draft is mostly right, tell Claude what to change rather than starting over. In Claude Cowork, Claude remembers the conversation and edits faster than it regenerates.

If the draft is fundamentally wrong, in a way that the rest of the work depends on, the prompt was missing an essential piece of context. Point Claude to that new context and ask it to make adjustments. For example, if a forecast ignored new locations that you never mentioned, direct Claude to the information about them and ask for revised scenarios.